# How to handle package changes for Claude Desktop on 3P on a Windows fleet

Claude Desktop on third-party (3P) is Claude Desktop with a managed configuration that switches it to third-party inference. On Windows it is installed from an `.msix` package, which requires administrator rights. Two maintenance jobs each carry a step that belongs in the rollout plan.

## Moving from the standard package to the offline package

Order matters in this job:

1. Back up user data on the Windows devices.
2. Only then replace the standard package with the offline package.

## Installing a new version

Once a new version is on the device, restart any Claude Desktop apps that are still open. Add the restart to the update procedure as its own step, after the installation.

## Checking the result

On a configured device, open Claude Desktop, choose **Help → Troubleshooting → Generate Diagnostic Report**, and click **Export to file**. In the saved `.zip`, `deployment-mode.txt` tells you whether the app is running in third-party mode. Compare the value of each key in `managed-config.txt` with the value you set. That comparison is needed on Windows because even a misspelled value under `HKLM\SOFTWARE\Policies\Claude` counts as machine policy and locks the in-app configuration window.

## If the workspace is blocked

Windows security policy can block the workspace in Claude Desktop on 3P. This is a recognized setup symptom with its own troubleshooting guide, separate from the guide for a workspace or Claude CLI download that fails, so pick the guide that matches what the device shows.